**Our usual practice is to start wrapped programs with a clean environment built from an allow list. Is that fine for the launcher we put in front of Claude Code?**

That approach breaks the sessions the launcher starts. A script set through `CLAUDE_CODE_PROCESS_WRAPPER` (Claude Code v2.1.208 or later, ignored on Windows) must pass every inherited environment variable through to its final `exec "$@"`. The per-session authentication tokens, the model and provider selection, and `CLAUDE_CODE_PROCESS_WRAPPER` itself all travel on that inherited environment. Rebuild it from an allow list and sessions break, while `/status` reports a launcher mismatch.

Adding variables is allowed, so injecting credentials is fine. Dropping inherited ones is the part to avoid.